Message requests in Go look the same under Workload Identity Federation as they otherwise would; the federation setup happens when the client is built. Given `fetchJWTSVID`, a function that returns a fresh JWT-SVID (the signed token for a SPIFFE workload), the Anthropic Go SDK at `github.com/anthropics/anthropic-sdk-go/v2` accepts it, with IDs read from environment variables, through `WithFederationTokenProvider` in its `option` package.

```go
client := anthropic.NewClient(
	option.WithFederationTokenProvider(fetchJWTSVID, option.FederationOptions{
		FederationRuleID: os.Getenv("ANTHROPIC_FEDERATION_RULE_ID"),
		OrganizationID:   os.Getenv("ANTHROPIC_ORGANIZATION_ID"),
		ServiceAccountID: os.Getenv("ANTHROPIC_SERVICE_ACCOUNT_ID"),
		WorkspaceID:      os.Getenv("ANTHROPIC_WORKSPACE_ID"),
	}),
)

message, err := client.Messages.New(ctx, anthropic.MessageNewParams{
	Model:     anthropic.ModelClaudeOpus5_6,
	MaxTokens: 1024,
	Messages: []anthropic.MessageParam{
		anthropic.NewUserMessage(anthropic.NewTextBlock("Hello, Claude")),
	},
})
```